**Can I control which columns and which top score the hillclimb report shows?**

*Our Claude app's eval emits three grades, and I never configured the report.*

Left alone, the eval hill-climbing report infers its metrics and performance columns from the data. To override that, set `metrics` and `perf_fields` in `_state.json`, the loop's state and report config file.

```json
"metrics": [
  {"id": "quality", "kind": "judge"},
  {"id": "pass",    "kind": "binary", "label": "Pass"}
],
"perf_fields": [
  {"id": "latency_s", "label": "Latency", "unit": "s"}
]
```

With several metrics, the headline is the first one whose kind is `binary`. Here that is `pass`, even though `quality` comes first. Only when no metric is `binary` does `metrics[0]` lead. Order the list with your intended headline in mind.